**Is Cowork enabled out of the box?**

*I assumed Cowork was opt-in for business plans and that I'd have to activate it before anyone could use it. True?*

It's the other way around for most organizations. On Claude Team and Enterprise plans where Chat and Cowork are separate options, Cowork is on by default, so an owner has to act only to turn it off.

The exception is an organization that has enabled HIPAA. There, Cowork is off by default.

You can see the current state by signing in as an Owner or Primary Owner and opening **Organization settings > Cowork**, where **Enable for your organization** is either on or off. Cloud sessions have a separate switch with different defaults.